**The question was sent, but no answer came back**

A user asked something while Claude was in the middle of reading files through other tools, and your application passed it on immediately. The reply never showed up. This happens often in that situation: the text that Anthropic recommends for prompting a reply rides on the answer to a `wait` call, and there was none. Unless the question is urgent, store it until a response calls nothing but `wait` or Claude's turn ends. The advice concerns async tools on the Claude API, with a supporting model.